**Q: I keep an OAuth credential for an MCP server in a Managed Agents vault. Does the TypeScript SDK have a call to validate it?**

It does. The Anthropic TypeScript SDK provides `mcpOAuthValidate` on the beta namespace `client.beta.vaults.credentials` for validating an MCP OAuth credential held in a vault. Pass the credential's ID as the first argument, not the vault's ID:

```ts
client.beta.vaults.credentials.mcpOAuthValidate(credentialID, { ...params })
```

The call sends POST `/v1/vaults/{vault_id}/credentials/{credential_id}/mcp_oauth_validate`. Its return type is `BetaManagedAgentsCredentialValidation`, which differs from the `BetaManagedAgentsCredential` type that `retrieve` and `update` return. Watch the spelling: the method name has a capital O and A in `OAuth`, and the URL segment is lowercase with underscores.